`jq -r '.[0].svids[0].svid'` pulls the bare JWT-SVID (a SPIFFE workload's signed token) out of the output of `spire-agent api fetch jwt -output json`, a step in verifying federation with the Claude API. The filter works because that flag returns a JSON array of two elements, the SVID response and the bundle response. Some SPIRE versions lack the `-output` flag and print a labeled block, in which case this filter extracts the token line from the default output:

```bash
awk '/^[[:space:]]*eyJ/{print $1; exit}'
```